A cluster administrator named Tomasz reviews every new workload, and he sends back any pod that runs as root or carries privileges it has no use for. A team has asked him to approve the pod that their Claude Code runners will connect through.

That pod is the Claude Code self-hosted Agent Proxy, and its example Kubernetes Deployment is already hardened. It runs as a non-root user, with user, group and `fsGroup` all at 10001, the same ID as the `agent-proxy` user in the example image. It uses the `RuntimeDefault` seccomp profile, forbids privilege escalation, drops all capabilities, mounts no service account token, and disables service links:

```yaml
automountServiceAccountToken: false
enableServiceLinks: false
securityContext:
  runAsNonRoot: true
  runAsUser: 10001
  runAsGroup: 10001
  fsGroup: 10001
  seccompProfile:
    type: RuntimeDefault
containers:
  - name: agent-proxy
    securityContext:
      allowPrivilegeEscalation: false
      capabilities:
        drop: [ALL]
```

The image must also hold an account entry for that user ID, or the proxy's `doctor` check fails its login check.